**Q: Database migrations in our tool must be approved by a team lead. If a user types "I know, just run it," what does the Claude Opus 5.6 check-in text say happens?**

Unless you've written a rule, it may well run. Anthropic's system prompt text for reducing unnecessary check-ins includes this sentence:

```text
If the user knows and still says to go ahead, do it, unless a rule requires the approval or the stakes are very high.
```

An informed user's go-ahead is therefore enough, with two exceptions: a rule demanding approval, or very high stakes. State the team-lead requirement as a rule in your system prompt so that the first exception covers migrations. Then enforce it in your application as well, because a prompt isn't a guarantee and this is a rule that must always hold.